`admin` is the broadest organization role in a Claude Console organization. It carries every permission found in the other four roles, namely Playground access, Claude Code, API key management and billing management, and it alone adds the ability to manage users. The `user`, `claude_code_user`, `developer` and `billing` roles have no user-management permission. This description applies to Console organizations, as Claude Enterprise organizations have their own role set.